**`ExitPlanMode` tool input in Claude Code hooks**

`ExitPlanMode` is the Claude Code tool that presents a plan and asks the user to approve it before Claude leaves plan mode. Claude saves the plan to a file beforehand, so a `PreToolUse` hook (a handler that runs ahead of the call) gets both pieces in `tool_input`: `plan` holds the Markdown content and `planFilePath` holds the file's location. A third field, the `allowedPrompts` array, is deprecated. Claude Code accepts it and then ignores it.

```json
{
  "plan": "## Refactor auth\n1. Extract...",
  "planFilePath": "/Users/.../plans/refactor-auth.md"
}
```